**Textbook passage: training exposure and why it distorts Claude model comparisons**

A benchmark is a fixed set of tasks with a scoring rule. Once its tasks are published, they can end up in the data that a language model is trained on, and a model that has met a task before may score better on it than on unfamiliar work. Anthropic names this risk in "Optimizing for cost and intelligence," its guide to balancing spend and quality on Claude Platform. The measurements there are Anthropic's internal runs, except where a reference says otherwise, but many of the benchmarks being run are public, so models might have seen the tasks in training.

The effect touches two quantities. Exposure can lift a score, and it can also change what a task costs. It does not act evenly, either: the size of the shift can differ from one Claude model to another and from one setting to another. This unevenness matters for anyone reading a comparison. A distortion of equal size everywhere would leave the gap between two configurations intact, while an unequal one can widen or narrow that gap.

One benchmark comes with a described check for this problem. SWE-bench Pro, introduced by Scale AI in 2025 in "SWE-Bench Pro: Can AI Agents Solve Long-Horizon Software Engineering Tasks?", is the benchmark for which the guide describes a test for recall, meaning reproduction of task content that a model met in training.

For a developer who is picking a Claude model or an effort level (the per-request setting that trades cost for intelligence), Anthropic's advice follows from these limits. The published comparisons serve as a guide to which options are worth trying, and the result should be confirmed on the developer's own tasks.